# Worked Example: A Genetic Screen That Hits a Wall

The Decision Tree Navigation skill in Anthropic's bio-research plugin illustrates its method with a genetic screen that has hit a wall. The skill offers a five-step framework for major branch points as a replacement for endless troubleshooting, and the screen can be followed through it.

**Step one** is to acknowledge the stuck point: the screen is not moving forward.

**Step two** is to move from Level 1, the hands-on work, to Level 2, where the researcher evaluates the project with fresh eyes.

**Step three** asks what is newly possible in technology or knowledge. This reflects the skill's view that a plan from 2 years ago should rarely be followed at a decision point, because a better alternative will exist. Since the project began, early experiments have taught lessons, assumptions have been tested, new papers have come out and technology has advanced.

**Step four** is to generate 3 alternatives. For the genetic screen, the skill lists these:

- Redo the computational analysis with a larger genome dataset.
- Use AlphaFold models to search for similar folds.
- Print and test a larger candidate set, since DNA synthesis is cheaper now.

**Step five** is the decision: troubleshoot more, or pursue an alternative.

The skill holds that most trainees should devote more time to their project's decision tree, and its output is a Decision Tree Map. That map has four parts: a visual map of the project's decision points, a schedule for how often it is updated, criteria for each branch point and a protocol for getting unstuck.